Each morning a tech lead named Bruno types the same filter into his error dashboard to find frequent bugs that nobody owns, and he wonders whether a script can reuse it. It can: according to the `sentry-api` skill reference in Anthropic's claude-tag-plugins repository, Sentry's issue search grammar in the API is the same as in the UI. The terms go in the `query` parameter of the issue search endpoints:

```
is:unresolved|resolved|ignored|assigned|unassigned|for_review
level:error|warning|info
assigned:me|user@x|team:slug
release:<version>|latest
environment:<env>
firstSeen:>2024-01-01
lastSeen:-24h
age:-24h
timesSeen:>100
has:<tag>
!has:<tag>
tagKey:tagValue
```

The bars separate alternative values. `tagKey:tagValue` stands for any arbitrary tag, and free text searches the message. Bruno's terms, `is:unassigned` and `timesSeen:>100`, carry over unchanged to `GET /api/0/organizations/{org}/issues/`.